**Briefing: Patent Terms in Section 11 of the GNU GPL v3.0**

*Context.* FFmpeg 7.0.2 appears under the GNU General Public License v3.0 in the third-party notices of the anthropics/skills repository. Section 11, "Patents", contains these rules.

*The contributor grant.* A contributor is a copyright holder who authorizes use of the Program, or a work it is based on, under the License; the work so licensed is its "contributor version". Every contributor gives a non-exclusive, worldwide, royalty-free patent license under its "essential patent claims" to make, use, sell, offer for sale, import, run, modify and propagate that version. Claims that only further modification of the contributor version would infringe fall outside the definition.

*Reliance on a patent license.* Someone may convey a covered work while knowingly relying on a patent license, at a time when its Corresponding Source (its source code) is not available for anyone to copy, free of charge and under the License, from a public network server or other readily accessible means. That person must make the Corresponding Source so available, give up the patent license's benefit for this work, or extend the patent license to downstream recipients.

*Grants to some recipients.* If, in a single transaction or arrangement, a party conveys a covered work and grants some recipients a patent license for a specific copy, the license automatically extends to all recipients of the work and works based on it.

*Discriminatory licenses.* A patent license is "discriminatory" when it excludes, prohibits or is conditioned on the non-exercise of rights the License grants. Conveying is barred under an arrangement in which one pays a third-party software distributor by extent of conveying and that distributor grants recipients such a license for the conveyed copies or specific products containing the work, unless the arrangement or grant came prior to 28 March 2007.